**Who pulls the image and injects secrets for Claude apps gateway on ECS?**

Fetching the container image from ECR and injecting Secrets Manager values are jobs of the ECS agent, so running Claude apps gateway on Amazon ECS takes a second IAM role besides the task role. The agent must be able to read the JWT signing key (`gateway-jwt-secret`), the OIDC client secret (`gateway-oidc-client-secret`), and the Postgres URL (`gateway-postgres-url`), using these actions:

```json
"Action": ["secretsmanager:GetSecretValue", "secretsmanager:DescribeSecret"]
```

Those permissions, together with the `AmazonECSTaskExecutionRolePolicy` managed policy, go on the execution role, which the worked AWS example calls `claude-gateway-execution`.